The cloud resources for a stargazing-guide app all exist in AWS, yet linking the Amazon S3 bucket to a workspace fails with `storage_not_attachable`.

In customer-owned storage for Enterprise Frontier Safeguards (EFS, in beta), an External Storage is Anthropic's record of your bucket. The Admin API attach request needs that bucket activated, and `external_storage_id` must name External Storage in your own organization. If activation was skipped, run it with the Python SDK:

```python
client = anthropic.Anthropic()

storage = client.beta.organization.external_storage.activate(
    "estrg_01SDCCSbTxrXDpWc1phhtcfK"
)

print(f"status: {storage.status.type}")
```

Anthropic checks the bucket, its KMS key, and the roles, and a pass sets the status to `available`. If the ID is wrong, correct it. Then resend the attach. When the error's `message` gives some other reason, contact your Anthropic account team.